**`.appAttest(clientID:)` in Claude for Foundation Models**

`.appAttest(clientID:)` is where an iOS or macOS app configures App Attest, the method that lets genuine installations of the app call the Claude API at `api.anthropic.com` without an API key. It belongs to Claude for Foundation Models, Claude Platform's Swift library for Apple Foundation Models. The argument is the client ID (`clid_...`) copied from the **Overview** tab of an app integration in the Claude Console. The package is in beta, requires the OS 27 betas, and its APIs might change during the beta.